Developers who want a Zoom Team Chat chatbot to send rich interactive messages, with buttons, menus, key-value fields and images, need to know the JSON shape of each card component. The partner-built Zoom plugin for Claude, published in Anthropic's knowledge-work-plugins GitHub repository, keeps that information in its team-chat skill. Inside the skill's `references` folder, the file `message-cards.md` holds the card structure, the component catalog and worked examples, under the title "Message Card Components Reference."